Admin permissions are a kind of access that custom roles can grant on Claude Enterprise plans, in addition to feature access. Each one opens a specific administrative area, such as billing, identity, or privacy, to a member without making that member an Owner. One of them, the Owner access permission, is broader: a custom role that includes it grants all of an Owner's admin permissions. A member receives these only when their role is set to "Custom."